A data engineer loads the results of her team's Claude API admin calls into a flat table, and two columns keep showing up as unreadable blobs after an identity provider is retired. They come from the beta Archive Federation Issuer endpoint (`POST /v1/organizations/federation_issuers/{federation_issuer_id}/archive`), whose response describes a federation issuer, a registered external OIDC identity provider. Two of its fields, `jwks` and `poll_status`, are nested objects. An example response shows them this way:

```json
{
  "jwks": {
    "type": "discovery",
    "ca_cert_pem": "ca_cert_pem",
    "discovery_base": "discovery_base"
  },
  "poll_status": {
    "consecutive_failures": 0,
    "last_fetched_at": "2019-12-27T18:11:19.117Z",
    "next_poll_at": "2019-12-27T18:11:19.117Z"
  }
}
```

In this example, `jwks` has `type` `"discovery"` along with `ca_cert_pem` and `discovery_base`, while `poll_status` holds `consecutive_failures`, `last_fetched_at` and `next_poll_at`. She unpacks each nested field into its own column.